Whether a SPIFFE workload still needs spiffe-helper to reach the Claude API depends on its language. In Java, the JWT-SVID (the workload's signed identity token) has to come from a file, since the Anthropic Java SDK has no alternative input for it. In the other SDK languages, an application that has a SPIFFE Workload API client library, such as go-spiffe for Go or py-spiffe for Python, can fetch the token itself and skip the helper. The SDK mechanism for that is called a token provider.